# The Claude Desktop deployment configuration and its activity record

An organization can have a Claude Desktop deployment configuration. It tells members' desktop apps which inference provider to use and which desktop policies apply. When an administrator creates or replaces it, the Compliance API feed (`GET /v1/compliance/activities`) records an activity of type `claude_desktop_deployment_configuration_updated`, whose object is named `ClaudeDesktopDeploymentConfigurationUpdated`.

The activity describes the outcome of the update and the settings it touched. It does not contain the configuration content. Three fields describe the outcome.

`provider` is the inference provider that the configuration selects after the update. It has six possible values: `"bedrock"`, `"foundry"`, `"gateway"`, `"mantle"`, `"unspecified"` and `"vertex"`.

`status` is the state after the update. `"active"` means that the configuration is delivered to members' desktop apps. The other values are `"disabled"` and `"unspecified"`.

`version` is the configuration's version number after the update. Numbering starts at 1, and the number goes up by one whenever the content or the status changes. Disabling a configuration that stands at version 3 produces version 4, even though its content is the same.

Three optional arrays then report what changed:

- `endpoint_changes` covers endpoint settings, together with the host names they pointed at before and after.
- `local_execution_settings_changed` covers settings that run or read something on members' machines.
- `identity_settings_changed` covers provider, project, account and client settings that are not URLs.

An excerpt from an activity for a newly created configuration could read:

```json
{
  "type": "claude_desktop_deployment_configuration_updated",
  "provider": "vertex",
  "status": "active",
  "version": 1
}
```

This record says that the first version selects the `"vertex"` provider and is being delivered to members' desktop apps.